Changed defaults and inputs that are newly rejected go entirely undetected by the automated compatibility check, and most breaks in hand-written API slip past it too, which leaves the contributor responsible for pointing them out. When a PR aimed at some branch other than the next-release branch hits a failure that also occurs identically there, that branch is where the break originates. Both warnings concern the `detect-breaking-changes` job, wherever CI runs it, and appear in the `CLAUDE.md` of the `anthropic-sdk-typescript` repository.